To switch off messaging for a particular project, a Claude user goes to that project's settings. The control is set per project. It applies to messaging between projects, the beta feature in the Claude apps that lets one project send messages to the user's other projects, which Anthropic's Claude changelog announced on December 22, 2026.